# Review of a scope request for a member onboarding script

A developer asked the primary owner of a Claude Enterprise organization for an Enterprise Admin API key. The script will invite new hires with the `managed` role, place them in groups on the invite, list pending invites, and set each member's spend limit once they join. A scope is a named permission selected on the key. The request listed these:

```text
write:members
write:spend_limits
```

**Comment 1: mixing APIs is fine.** `write:members` belongs to Admin API user management and `write:spend_limits` to the Spend Limits API. A single key may carry scopes from different APIs, so the script needs only one key.

**Comment 2: the role needs a second scope.** Assigning `managed`, whether on an invite or on a role change, takes `write:members` and `write:rbac_groups` together. Assigning groups on an invite takes that same pair. Add `write:rbac_groups`.

**Comment 3: listing invites is a read.** Write and delete scopes leave read endpoints uncovered, and `write:ip_allowlist` is the only exception. The script lists invites, so add `read:members`. If it later looks up current limits, it will need `read:spend_limits` too.

**Comment 4: know what the group scope touches.** Groups are owned by the parent organization, which can hold several linked organizations, and those organizations share the groups. `write:rbac_groups` can create, rename, and delete groups and add or remove their members, so its effect can extend past the organization where this key is created.

The revised list:

```text
read:members
write:members
write:rbac_groups
write:spend_limits
```